A freelance web developer is signed in to Claude Code with her Claude.ai account. Last week she exported `ANTHROPIC_API_KEY` in her shell profile for a client's script. Now Remote Control and `/schedule` are unavailable, and her claude.ai MCP connectors are gone too, although her login is still there.

The API key is the cause. Claude Code 2.1.139 (May 11, 2026) disabled four things whenever `ANTHROPIC_API_KEY`, `apiKeyHelper`, or `ANTHROPIC_AUTH_TOKEN` is set: Remote Control, `/schedule`, claude.ai MCP connectors, and notification preferences. This held even if a Claude.ai login also existed, so signing in again was no fix. The stated way to use these features was to unset the API key. She should clear `ANTHROPIC_API_KEY` from the environment in which she starts Claude Code, and check that `apiKeyHelper` and `ANTHROPIC_AUTH_TOKEN` are not set either.